**What kinds of crisis help can show up while I'm chatting with Claude?**

You might see two kinds of support. The first is crisis helplines, where you talk to a trained person by phone, text, or chat at any time of day. The second is a digital safety plan, which is a short, personal plan you make to help you get through moments when thoughts of suicide or self-harm come up. Claude may display these resources in a banner or inside its responses. They are designed to connect you with people who specialize in helping during difficult moments and with tools that can help you stay safe. For a medical emergency, an active injury, or immediate physical danger, contact emergency services instead.